A status board at a biotech startup shows a colored badge beside each Claude organization, and the developer currently guesses the badge from the name: anything containing "API" is assumed to be a developer account. A renamed organization just got the wrong color.

The Compliance API's List organizations response has a field for this, `organization_type`:

| Value | Meaning |
| --- | --- |
| `claude_enterprise` | claude.ai organization on the Enterprise plan |
| `claude_team` | claude.ai organization on the Team plan |
| `claude_platform` | Claude Console organization |
| `null` | Any other kind, such as a claude.ai organization on another plan |

The board should map the three strings to badges and give `null` a neutral one. Anthropic can add values, so a strict check that fails on an unfamiliar string is a mistake. Any value the code doesn't recognize should be treated as `null` and receive the neutral badge.